Suppose a Claude Enterprise MCP tunnel runs in two clusters and only one serves a certificate from the new certificate authority (CA). If the old CA is revoked now, requests fail immediately on the cluster that still depends on it, and they keep failing until an Owner adds that CA back or you replace it. Get each install onto the new certificate and pass a tool-call test first. An Owner then finds the old fingerprint under **Certificates** and revokes that CA.